The own-certificate command prints the certificate authority (CA) fingerprint for a Claude Enterprise MCP tunnel install, release 3.0.0 or later, that serves your own server certificate. It reads a file called `ca.crt` in the current directory:

```bash
openssl x509 -in ca.crt -noout -fingerprint -sha256 | cut -d= -f2 | tr -d : | tr A-F a-f
```

Change first to the directory that holds the `ca.crt` of the CA that signed the install's deployed `tls.crt`. That CA might not be the newest one you have.